Afraid of alerting Anthropic's reviewers to unfinished work, the developer of a choir-rehearsal planner has avoided trying the registration prompt on claude.ai. He also expects to get just one look at it per account.

Neither worry applies to the test page for sign-up from your connector, a feature of the Signing in with Claude beta. Testing there doesn't start a review. The page also brings up the **Continue with Claude** dialog box every time he clicks **Connect** or **Test again**, so he can repeat the flow.

The test page is the place to start, because the chance for a private trial ends later: after Anthropic turns the dialog box on for the listing, it can't be restricted to testers. He reaches the page from the Claude Console, through **Test sign-in** on the connector's row under **Connectors** on the OAuth app's **Settings** tab.